Thousands of product reviews a day get tagged by topic in an e-commerce plug-in that uses Claude Haiku 5.5. A retailer wants the safety data for its traffic kept in its own bucket. The plug-in's author assumes that only larger models qualify and starts planning a rewrite.

No rewrite is needed on the right platform. Enterprise Frontier Safeguards (EFS) lets eligible customers use supported models with safety data in a bucket that they or the vendor hold, and two Haiku models qualify for customer traffic: Claude Haiku 5.5 and Claude Haiku 4.5. Both are supported in beta through the Messages API on the Claude API and on Claude Models on Google Cloud (Anthropic managed).

Haiku is absent from the EFS lists for Amazon Bedrock (bedrock-runtime) and Claude Models on Google Cloud (Google managed). The author's company needs Anthropic's approval, and a retailer holding its own bucket must be eligible.